**Two jobs, one store, different rules**

Owen runs a property management office with two scheduled agents that share one set of saved notes. The maintenance agent should log repairs there, while the newsletter agent should look up only completed work. He has been pasting these rules into every opening message.

Claude Managed Agents deployments (beta) have a dedicated place for them. A `memory_store` resource attaches a memory store to each session, and its optional `instructions` field gives the agent guidance on how to use that store. The guidance is per attachment, so each deployment can carry different text for the same store. It is rendered into the memory section of the system prompt and is limited to 4096 characters.

For the maintenance deployment's `POST /v1/deployments` body:

```json
"resources": [
  {
    "type": "memory_store",
    "memory_store_id": "memstore_example123",
    "instructions": "Log each repair with its unit number and date."
  }
]
```